Locked periods can cause errors when new fiat values are written to swap legs in TRES Finance, and handling those errors gracefully is the reason for sending the updates individually. After the user confirms, Claude is told to call the `setManualFiatValue` mutation separately for each inflow subtransaction instead of batching the calls. That one-at-a-time instruction belongs to the execution step of the tres-asc845-swap-reprice-skill, the ASC 845 swap repricing skill in the TRES Finance plugin for Claude Code.